**Q: Our plugin list in Claude has gotten long. Fastest way to find one person's skills, or the most popular items?**

Use the controls above the table on the **Inventory** tab of **Plugins & skills**, or the **Plugins** page, in your Claude Team or Enterprise **Organization settings**. For one person's items, select **Add filter** and filter by **Author**. On the **Inventory** tab, **Add filter** also offers **Type**, which shows only skills or only plugins. For popularity, set **Sort** to **Most users**; the other orders are **Newest** and **Name A–Z**.

You can also use **Search by name**, filter by **Source** (your organization's marketplaces, Anthropic, or members), or filter by **Audience** to see items by who can use them.